The reconnect procedure for a Claude Managed Agents (beta) stream that drops during an event delta preview has two steps: reopen the stream, and list the event history with `GET /v1/sessions/{session_id}/events`. The incremental deltas are not replayed. The history does hold every buffered event emitted while the client was disconnected, and that includes the `agent.message` the interrupted preview was waiting for, which carries the complete response text.